**Onboarding note: the room booking tools in our repository**

Our repository includes a file named `.mcp.json` in its root folder. It tells Claude Code how to start `rooms`, our Python MCP (Model Context Protocol) server, which gives Claude tools to find and book rooms. We created the file by running this in the root folder and committing the result:

```bash
claude mcp add --scope project rooms -- \
  uvx --from "mcp[cli]==2.4.0" mcp run path/to/server.py
```

The file stores the server's start command. Each time you open a Claude Code session in the repository, that command runs on your computer, and the server stays up until you exit Claude Code. Because the path to the server file is relative, it doesn't matter where you cloned the repository.

Three things are needed on your side:

1. Install uv, since the start command uses `uvx`.
2. Run the booking API that the server calls.
3. Start `claude` in the repository's root folder. If you start in a subfolder, Claude Code searches for `path/to/server.py` inside that subfolder, and the server fails to connect.

Expect an approval request in your first interactive session here. Claude Code asks you to approve the server, and normally it won't start a repository's MCP server in an interactive session until you do. There is one exception to know about: running `claude -p` with a single prompt skips the approval and starts project MCP servers right away. In that mode, the command in `.mcp.json` runs on your machine without asking first.